**Q: When I pull connector usage over a date range, how does the end of the range work? And if I leave it off and midnight passes while I'm paging, does my window move?**

The window stays fixed. On the Claude API's `GET /v1/organizations/analytics/connectors` endpoint, an omitted `ending_date` defaults to today. That default is resolved once, when the first page is served, and reused for the rest of the pagination sequence.

When you set it, `ending_date` is a UTC date in YYYY-MM-DD format and marks the exclusive end of the range. It is only valid with `starting_date`, the inclusive start. It can be at most today and at most 366 days after `starting_date`.

```
GET /v1/organizations/analytics/connectors?starting_date=2026-02-01&ending_date=2026-03-01
```

This covers February 2026. Access requires a Claude Enterprise plan and a key with the `read:analytics` scope.